**Design note: adding an authenticated MCP server to a self-hosted Claude Managed Agents deployment**

A team plans to let its agents search an issue tracker through a Model Context Protocol (MCP) server at `mcp.example.com`. An MCP server supplies agents with tools for working in another system. The team runs a self-hosted Claude Managed Agents server, which connects only to hosts on its allowlist.

**Host access.** The allowlist starts empty, so the exact hostname goes into the settings file, and the change is applied, before the agent is saved:

```yaml
mcp:
  allowed_hostnames:
    - mcp.example.com
```

**Credentials.** The tracker's MCP server requires authentication. In Claude Managed Agents, a vault is the place for credentials that MCP servers need. Since this one uses OAuth, its tokens become an `mcp_oauth` vault credential. The self-hosted server accepts that credential only if it has an encryption key or a secret manager, and the Kubernetes and Docker Compose installs set the encryption key. The token endpoint's exact hostname also joins `mcp.allowed_hostnames` so that refresh works.

**Result storage.** Searches can match many issues and produce long output. The self-hosted server retains up to 8 MiB of a tool result. The team wants a smaller amount stored, so it will reduce `mcp.max_result_bytes`, found in the MCP server settings.

**What the agent reads.** The design does not assume that a whole search result reaches the model. Long results get shortened, and the model may see just a portion of what the server holds. The team therefore plans for narrow searches whose results are short, in preference to one call that lists every issue.